**Q: I handle infrastructure, not prompts. What endpoint and capacity work comes with a move to Claude Sonnet 5.6?**

The answer depends on the model your teams use today.

For services on Claude Sonnet 4.6, Sonnet 4.5, Sonnet 4, or Haiku 4.5, there are two conditional steps. Replace regional endpoints if you call the model through Claude Models on Google Cloud (Google managed). If you have a Priority Tier commitment, plan your Claude Sonnet 5.6 capacity without Priority Tier.

For services on Claude Sonnet 5.5, the capacity step is different: move heavy traffic gradually on the Claude API. From any starting model, also check that your platform, deployment, region, SDK, and any gateway support `claude-sonnet-5-6`.